**Can Claude Code show me which API calls and tool runs came from a particular prompt?**

Yes, through distributed tracing, which is a beta feature of Claude Code's OpenTelemetry export. OpenTelemetry (OTel) is the format Claude Code uses to send telemetry to your own backend. With tracing on, Claude Code exports spans, the individual units that make up a trace, and those spans link a user prompt to the API requests and tool executions that the prompt triggered.

Tracing is off by default, so a setup that already exports Claude Code metrics or events won't produce spans until you turn tracing on. That takes `CLAUDE_CODE_ENABLE_TELEMETRY=1`, `CLAUDE_CODE_ENHANCED_TELEMETRY_BETA=1`, and a value for `OTEL_TRACES_EXPORTER`.